# Choosing a detection and response integration for Claude

Security operations teams can route Claude activity into a detection product by way of the Claude Compliance API, which Claude Enterprise plans and Claude Platform customers can use. Four integrations handle this work differently, and the questions below separate them.

**Should an outside provider investigate and respond for you?** Look at eSentire Atlas. It delivers 24/7 managed detection and response for Claude usage. eSentire ingests activity events and conversation content, correlates them with endpoint, identity and cloud telemetry, and acts on threats and policy violations on the customer's behalf.

**Will your own security operations center (SOC) do the analysis?** Exaforce loads Compliance API activity, chat and file data into the Exaforce Agentic SOC Platform. Analysts get a governed, SOC-ready view in which to monitor, detect and investigate risky Claude activity next to their other security signals.

**Are AI agents at runtime the main concern?** Evoke Security provides runtime threat detection and response for AI agents, with coverage of Claude Code and Cowork. The Compliance API integration stretches that coverage to the Claude Enterprise conversation layer, so that chats, files, projects and activity events sit alongside endpoint telemetry in Evoke's detection and response platform.

**Do you want Claude judged by the same rules as your other AI tools?** Kapalins places Claude Enterprise activity on one timeline with every other AI tool in the organization. Each event is attributed to a user and checked by the same policy engine and detection rules, and the incidents it raises come with an evidence chain.

Chat-based detection needs Claude Enterprise data, because the Compliance API returns no prompts or model responses for the Claude Platform.